**Troubleshooting: a name is missing from the installed Anthropic PHP SDK**

When a type, field, beta value or resource cannot be found in the Anthropic PHP SDK, compare the installed version with the release that introduced it.

**`model_context_window_exceeded` is not among the stop reasons.** A stop reason states why a response ended. This value was added in 0.39.0 on 2026-07-23.

**There are no `tool_change` events.** They were introduced in 0.40.0 (2026-07-24), along with tool addition/removal blocks. The `mid-conversation-tool-changes-2026-07-01` beta came one release later, in 0.41.0 (2026-08-06). An installation at 0.40.0 therefore has the blocks and events but predates that beta.

**`input_transformations` is absent from the message response type.** Version 0.43.0 (2026-08-20) added the field to beta message responses, so check both the version and whether the code uses the beta response. The same release added support for message threads, also in beta.

**The default user profiles beta differs after an upgrade.** Version 0.43.0 changed the default to `user-profiles-2026-08-18`.

**`SessionThreadAgentEntry` is undefined.** This type describes a session thread's agent, and it first shipped in 0.44.0 (2026-08-26).

**The organization resources cannot be found.** Version 0.44.0 placed the Admin API organization resources under `client.beta.organization`. The Organization API endpoints later became generally available in 0.53.0 (2026-09-30).

**`thinking-display-updates` is not available as a beta.** It was another 0.44.0 addition. That release also filled in missing public beta values in the `AnthropicBeta` enum.

An installation at 0.44.0 or later postdates every one of these additions except the general availability of the Organization API.